**Per-user call log operations in the Zoom Phone API**

`phoneUserCallLogs`, `syncUserCallLogs` and `deleteCallLog` handle the call logs of a single Zoom Phone user, selected by `userId`. According to the Phone API reference in the partner-built Zoom plugin of Anthropic's knowledge-work-plugins repository, `phoneUserCallLogs` gets the user's call logs, `syncUserCallLogs` syncs them with a GET request, and `deleteCallLog` deletes the call log whose `callLogId` ends the path.

```
GET    /phone/users/{userId}/call_logs               phoneUserCallLogs
GET    /phone/users/{userId}/call_logs/sync          syncUserCallLogs
DELETE /phone/users/{userId}/call_logs/{callLogId}   deleteCallLog
```